The log from a nightly job at a furniture maker shows the same rejection three times: `workspace_policy_violation`. The job tries to disconnect an Amazon S3 bucket from the workspace of a parts-catalog assistant.

The refused call is the Admin API detach for Enterprise Frontier Safeguards (EFS, in beta on Claude Platform), which sets `inference_data_privacy.safeguards_storage` to type `internal` and `inference_data_privacy.human_review` to type `enabled`. For a workspace that keeps Sealed Safety Data, Anthropic refuses this request when the organization's policy has either of two requirements: that storage be customer-owned, or that Anthropic Human Review stay off. The request moves away from customer-owned storage and turns review on, so either rule stops it.

The fix is a matter of order. Someone changes the organization's policy first, and the job sends the detach request after that.